Support staff at a crop-forecasting service keep forwarding the same question to engineering: does a given farm cooperative's approval include the encryption key, the storage bucket, or both? A developer decides to put the answer on the internal account screen.

The service offers Enterprise Frontier Safeguards (EFS) on Claude Platform, and two entries in the customer's user profile answer it. Retrieve the profile with `GET /v1/user_profiles/{id}` and look under `programs.efs.features`:

```json
"cmek": { "status": "active" },
"storage": { "status": "active" }
```

`cmek` lets the customer's traffic use an encryption key. `storage` lets that traffic use a bucket. In both cases the holder can be either party: the forecasting service itself or the cooperative. The screen's labels shouldn't imply that only customer-held keys and buckets count. Each entry's `status` is `active` or `inactive`, so the screen shows two separate lines.